A `claude -p` run on a new machine may complete without the MCP servers the organization provides, while an interactive Claude Code session on that first launch picks them up partway through. The reason is timing: nothing from server-managed settings is cached yet, so the server list can arrive after startup. Interactive sessions connect the servers the moment it lands, but a `-p` run already in progress can end without them. The list is the `managedMcpServers` key, read by v2.1.259 or later. Users on gateway sign-in aren't affected.